Marketing copy that should be substantiated, reframed or cut gets flagged in Claude for Legal by `/product-legal:marketing-claims-review`, the Marketing Claims Checker agent. A product launch that must be weighed against the legal team's own risk calibration goes to `/product-legal:launch-review`, the Launch Reviewer agent. The `product-legal` plugin in Anthropic's `anthropics/claude-for-legal` repository provides both. They make a lawyer's review faster, and the lawyer keeps professional responsibility for the outcome.